**I went through the steps to regenerate our tunnel's setup-created CA, and the fingerprint is identical to before. Is that normal?**

No. On a Claude Enterprise MCP tunnel, a matching fingerprint means the certificate authority (CA) wasn't replaced. Revoke nothing. Recheck the conditions for the procedure: on Helm, `tunnel.domain` is set, `certificates` contains only `setupTokenSecret` naming the `tunnel-setup` Secret, and `setup.skip` isn't `true`. On Docker Compose, the `setup` service and `.env` match the reference deployment apart from your own values, forward proxy lines and any `COMPOSE_PROJECT_NAME` line. Then restart from the step that deletes the stored CA.

Once the new fingerprint differs from the recorded one, wait. Helm installs need every old pod gone, and Docker Compose installs need the new server certificate on each added host. After that, test the tunnel with a tool call.